`allowed_hosts`, the host allowlist of a `limited` Claude Managed Agents (beta) environment, should be filled according to two rules. First, list only hosts that you operate or trust. Second, avoid `*.` wildcards and shared-hosting domains where anyone can publish content. An exact entry such as `help.example.com` for your own help center follows both rules.